By Monday morning a ski resort needs its lesson-booking agent back in service. The agent runs on Claude Managed Agents, and the administrator paused it on Saturday after a risk detection flag. Customers can't begin new conversations, because a pause blocks new sessions.

Two tasks come before turning it back on. The administrator applies the fix, then updates the existing sessions, since those keep the tools they started with. After that, ending the pause takes two clicks: **Resume**, followed by **Resume agent** to confirm.

New sessions can start from that point. The sandboxes that the pause ended are not recovered, and that applies to all of the agent's sessions. If automatic pause is on in risk detection, the next check can pause the agent again.